Kwame, who handles litigation support at a manufacturer, follows each case's to-do items on a shared board of tickets. His team is trying a legal plugin, and he wants to know whether the ticket system can be connected.

In the Legal Productivity Plugin in Anthropic's knowledge-work-plugins repository, such systems fall under `~~project tracker`, the placeholder for whatever tracking tool the user connects. The included MCP server is Atlassian (Jira/Confluence). Linear and Asana are listed as other options. If Kwame's board is in Jira, it matches the included Atlassian server. If it is in Linear or Asana, he connects an MCP server for that tool instead. The plugin is tool-agnostic, meaning it describes workflows by category rather than by specific product, so any MCP server in the project tracker category works.